`anthropic.APIStatusError`, in the latest Claude API Python SDK, exposes the parts of an error response as attributes. `status_code` is the HTTP status, `type` is `error.type`, and `api_message` is `error.message`. `error_code` holds `error.details.error_code` and `details` holds `error.details`, each only if the response has one. `request_id` gives the request ID.

```python
client = anthropic.Anthropic()

try:
    client.messages.create(
        model="claude-opus-5-6",
        max_tokens=1024,
        messages=[{"role": "user", "content": "Hello, Claude"}],
    )
except anthropic.APIStatusError as e:
    print(e.status_code)
    print(e.type)
    print(e.api_message)
    print(e.error_code)
    print(e.details)
    print(e.request_id)
```